`https://api.zoom.us/v2` is the base URL given for the Zoom Accounts API, and the canonical OpenAPI JSON describing that API is published at https://developers.zoom.us/api-hub/accounts/methods/endpoints.json. A developer who needs the root address for account or dashboard calls, or who wants the official endpoint definitions, finds both values stated near the top of `references/accounts.md`, the Accounts reference in the rest-api skill of the partner-built Zoom plugin for Claude.